An employer might ask for a payroll report, want report data exported, need a CSV, XLS or XLSX download, or have a question about the report builder or the reporting library. Requests like these go to the skill in the Remote.com plugin for Claude that uses tools to create and download reports, `remote-reporting`.